**Q: How do I tell whose identity a given API key runs under?**

Read the `principal` field of the Claude API's `APIKey` object. A principal is the User or Service Account that the key acts as. For a User, it looks like this:

```json
"principal": {
  "type": "user_actor",
  "user_id": "user_01WxYzAbCdEfGhJkMnPqRsTu"
}
```

For a Service Account, `type` is `"service_account_actor"` and the ID is in `service_account_id` instead of `user_id`. Check `type` first so you read the right ID field. When the key is not bound to any principal, `principal` is `null`, so handle that case as well.